The claude-md-improver skill in Anthropic's claude-md-management plugin presents every suggested CLAUDE.md change in three steps, according to its update guidelines. First it identifies the file and where the change goes:

```
File: ./CLAUDE.md
Section: Commands (new section after ## Architecture)
```

Next it shows the change as a diff, with added lines marked `+`:

```diff
 ## Architecture
 ...

+## Commands
```

Finally it explains the reason in a note that begins "Why this helps:".